An engineer on a home-repair advice assistant worries about an edge case. Her requests end in different kinds of content, and she wonders whether a call will fail when the final piece cannot be cached. She is about to write code that inspects the tail of each prompt.

With automatic prompt caching on the Claude API, that check is unnecessary for avoiding errors. Automatic caching is turned on by a top-level `cache_control` field, and the system chooses the breakpoint, the point up to which the prompt prefix is cached. If the last block is not an eligible target, the system silently walks backward to the nearest eligible block. If it finds none, it skips caching for that request.

Because both outcomes are silent, she confirms what happened through the response's `usage` object, reading `cache_creation_input_tokens` and `cache_read_input_tokens`.